**Can I commit Claude Code's worktree config for my whole team?**

I assumed the `worktree` setting was personal and had to live in my home directory. Is that right?

Mostly not. Claude Code accepts the `worktree` key in any of its four settings files: user settings at `~/.claude/settings.json`, project settings at `.claude/settings.json`, local settings at `.claude/settings.local.json`, and the managed settings your organization deploys. For a team, the project file works for `baseRef`, `symlinkDirectories`, `sparsePaths`, and `bgIsolation`.

Your assumption holds for one sub-key. `worktree.location`, which picks the worktree folder for Claude Desktop SSH sessions, is user scope only and belongs in `~/.claude/settings.json` on the remote machine.